A print shop technician keeps receiving posters where a headline runs past the edge or a caption sits on top of a shape. A customer mentions making artwork with Claude, and he asks whether anything in its instructions guards against such faults.

The canvas-design skill in Anthropic's anthropics/skills repository has explicit layout rules, which apply regardless of text scale:

- Nothing falls off the page.
- Nothing overlaps.
- Every element is contained within the canvas boundaries with proper margins.
- All text, graphics and visual elements have breathing room and clear separation, which Claude is told to check carefully.

The skill gives its reason in one sentence: "This is non-negotiable for professional execution." A poster with large, aggressive type is held to these rules just as a piece with small, quiet labels is.